Slide seven of a meetup talk about a stargazing-event planner says, "Google processes everything, and nothing leaves Google Cloud." The speaker wants to confirm the line before presenting.

Both halves need rewriting. The planner calls Claude Models on Google Cloud (Anthropic managed), which is the Claude API run by Anthropic and reached through the team's Google Cloud project. Google Cloud handles access and billing, which explains why the line felt plausible. The data processor, however, is Anthropic. Some supporting services also process data outside Google Cloud, and Anthropic's trust and safety systems are one example.

An accurate slide would read: "Google Cloud provides access and billing. Anthropic is the data processor, and some supporting services, such as its trust and safety systems, process data outside Google Cloud."